**My workspace automation uses an Admin API key. Will it work unchanged on Anthropic managed Google Cloud?**

Not with that key. Claude Models on Google Cloud (Anthropic managed), the Claude API run by Anthropic and reached through your Google Cloud project, doesn't support API keys of any kind, and that includes Admin API keys. You authenticate with Google Cloud credentials instead. The Admin API itself is still available for managing workspaces, so what changes is how the job proves its identity. Check the URL too: workspace endpoints on this offering use the base URL without the workspace. If the automation also reads usage or cost, `roles/claude.admin` is the only predefined IAM role that allows those calls.